# Choosing between Amazon Bedrock and Claude Platform on AWS for compaction with preserved thinking

Compaction with preserved thinking is a beta Messages API feature. The API summarizes older messages into a compaction block, and the thinking blocks in turns kept after that block can remain valid. Both Amazon Bedrock and Claude Platform on AWS offer it, so the choice between them depends on the model you want.

| Model | Amazon Bedrock | Claude Platform on AWS |
| --- | --- | --- |
| Claude Fable 5.2 | Not listed | Beta |
| Claude Fable 5.1 | Beta | Beta |
| Claude Opus 5.6 | Not listed | Beta |
| Claude Opus 5.5 | Beta | Beta |
| Claude Sonnet 5.6 | Not listed | Beta |
| Claude Sonnet 5.5 | Beta | Beta |
| Claude Haiku 5.5 | Beta | Beta |
| Claude Mythos 5.2 | Not listed | Not listed |
| Claude Mythos 5.1 | Not listed | Not listed |

**If you need Claude Fable 5.2, Claude Opus 5.6 or Claude Sonnet 5.6,** pick Claude Platform on AWS. These three models are the whole difference between its seven supported models and Bedrock's four.

**If you use Claude Fable 5.1, Claude Opus 5.5, Claude Sonnet 5.5 or Claude Haiku 5.5,** either platform works, because all four Bedrock models are also supported on Claude Platform on AWS.

**If you need Claude Mythos 5.2 or Claude Mythos 5.1,** neither one lists it for this feature. The Mythos models have it only on the Claude API, Claude Models on Google Cloud (Google managed), and Microsoft Foundry (hosted on Anthropic).